An engineering manager has an AI draft a build-status bulletin on the first try, yet her colleagues say it is hard to read. Anthropic's CI team also had to rework a report of this kind, the one from ci-weather, the agent that posts a newsroom-style report on CI health to a public company channel. Sachin Malhotra offered what he called "one honest note" in his August 18, 2026 article: the team needed to iterate the report format several times. Claude can one-shot a skill that generates a status report, he said, meaning it can produce one in a single attempt, but what makes the report readable is team-specific taste. His summary was, "It's human communication, not plumbing." By that account, the manager's next step is to revise the format for her own team's readers.